A backend service hosted in a VPC (virtual private cloud) may need to call Claude at `aws-external-anthropic.{region}.api.aws`, the base URL of Claude Platform on AWS. This Anthropic-operated platform supports connecting the VPC to its endpoint, and the AWS service that makes the connection is AWS PrivateLink.